**Reading guide: matching claims about Claude and clinical records to who made them**

Several statements on Anthropic's healthcare solutions page deal with Claude's work on charts, records and clinical data. They differ in who is speaking and in what was measured, so each one answers a different question.

*If the question is about chart review time in primary care,* the relevant case is Elation Health. Anthropic's case study summary reports that Elation Health cut chart review time by 61% with Claude. The benefit described is that primary care clinicians spend less time on documentation and more on patients.

*If the question is about speed and accuracy together,* look to Carta Healthcare. Its case study summary, also written by Anthropic, says the company uses Claude to reduce clinical data processing time by 66% while achieving 99% accuracy.

*If the question is about building a product on Claude,* Brellium offers an executive's testimony without percentages. CEO and Co-Founder Zach Rosen says that Claude "powers our clinical extraction engine, cuts implementation timelines, and gives our GTM team dev-level capabilities." GTM stands for go-to-market. Rosen's point is that faster building gets clinics out of manual chart review and back to patients sooner.

*If the question is about general capability,* the claim is Anthropic's own and names no model version. The company says Claude understands the complexity of medical coding, payer rules and clinical decisions, reviews an organization's records and policies, and shows where its answers came from. Anthropic's assertion that work which took days now takes minutes is a general one and is not attached to a named customer.